The system prompt paragraph below limits what Claude Sonnet 5.5 adds to a coding task on its own. The model tends to include unrequested tests, documentation, and small supporting files at every effort level, more so at higher effort. At `xhigh` and `max`, the paragraph reduces those additions and makes changes smaller overall.

```text
When the work the user asked for is done and checked, stop and report. Don't add features, tests, files, docs, or refactors that weren't asked for. If you think one would help, mention it at the end instead of doing it.
```